**Q: One of our contractors belongs to two Claude organizations, and only ours has CMEK. Whose key covers the standing instructions she wrote for Claude?**

Anthropic's key covers them. On Claude Enterprise, Cowork **Global instructions** and the **Instructions for Claude** section of Personal preferences aren't encrypted with your customer-managed encryption key (CMEK). They are set at the account level and shared across all of a user's organizations, so the same text applies in both of hers.

Her account data is outside your key too. For every user in your organization, names, email addresses, profile pictures, and device names are encrypted with Anthropic's key.